**Q: How does a policy-monitor run in ai-governance-legal end? Does it decide the next move for me?**

It closes with a next-steps decision tree, and the lawyer picks the branch. The policy-monitor skill in Anthropic's AI Governance plugin (ai-governance-legal) follows the tree defined under `## Outputs` in the plugin's CLAUDE.md configuration file.

There are five default branches: draft the X, escalate, get more facts, watch and wait, and something else. The skill calls these "a starting point, not a lock-in" and tells Claude to customize the options to what the skill just produced. In the skill's own words, "The tree is the output; the lawyer picks."